Three kinds of right call for three sets of facts in a cease-and-desist letter. Common-law rights are supported by a first-use date, their geographic scope and evidence of acquired distinctiveness. A copyright is identified by registration number, title, year and work description. A trademark is described by its registration number, class, first-use date and registration status. Claude is directed to state these details in the fifth part of the letter by the `cease-desist` skill, which ships in the ip-legal plugin of Anthropic's claude-for-legal repository.